For a Ruby application, the Claude API version in use follows from the SDK: requests carry the version that was current when the SDK's major version was released. Reaching `2026-10-21` thus calls for the first Ruby release built on it, which is version 2.0.0 of the `anthropic` gem. On Amazon Bedrock, only Claude 4.7 and later models support that API version.